**Counting tokens for a structured output request in Ruby**

If you want a token count for a Claude request that uses structured outputs, there is no need to strip the format out first. The Anthropic Ruby SDK takes the same `output_config: {format: Output}` argument for counting as it does for creating a message, where `Output` inherits from `Anthropic::BaseModel`. The method to call on the client's `messages` resource is `count_tokens`.

```ruby
class FamousNumber < Anthropic::BaseModel
  required :value, Float
end

class Output < Anthropic::BaseModel
  required :numbers, Anthropic::ArrayOf[FamousNumber]
end

# anthropic is an Anthropic::Client
result = anthropic.messages.count_tokens(
  model: "claude-sonnet-5-6",
  messages: [{role: "user", content: "give me some famous numbers"}],
  output_config: {format: Output}
)
```